Oleg reviews a pull request at a software company that is adding Zoom Cobrowse to its support site. The author named one token field `user_identity` and added an extra field for the agent's team name. Oleg wonders whether either choice matters.

Both do. The Cobrowse SDK authorization reference in the partner-built Zoom plugin (in Anthropic's knowledge-work-plugins repository) says that Cobrowse token validation is strict. The claims, meaning the named fields in the payload of the JWT (JSON Web Token), must use these names exactly:

- `user_id` (not `user_identity`)
- `app_key`
- `role_type`
- `user_name`
- `iat`
- `exp`

The reference also advises against adding unrecognized custom claims unless Zoom docs explicitly support them for the SDK version in use. Oleg asks the author to rename `user_identity` to `user_id` and to drop the team field unless the Zoom docs for their SDK version explicitly support it.